At a small game studio, only Tomasz remembers why the save system must never touch the networking layer, and the build steps live on a wiki page that half the team has forgotten. When colleagues ask Claude Code for changes, the agent has seen none of this, and Tomasz ends up explaining it in review comments.

CLAUDE.md addresses this problem. Knowledge that used to sit in people's heads and on wikis becomes a file in the repo that Claude reads at the start of every session. Tomasz writes down the save-system rule and moves the build commands over from the wiki. The file is not his alone afterwards, because the whole team maintains it and iterates on it whenever a mistake is made. Its subjects are conventions, commands, architecture and common mistakes, and it should stay under a page.